**Default stack for new projects in riv2025-long-horizon-coding-agent-demo**

The CLAUDE.md of Anthropic's archived riv2025-long-horizon-coding-agent-demo repository has Claude Code suggest a default stack for new projects: React + Vite + Tailwind on the frontend and Lambda + DynamoDB + CDK on the backend. Any choice is accepted, but a non-default one calls for notes on what may need adjusting. A frontend that does not use Vite requires an update to the build step in `deploy-preview.yml`. A backend that does not use Lambda needs a new deploy workflow, since `deploy-infrastructure.yml` assumes CDK + Lambda. A database other than DynamoDB may need VPC config in the CDK stack.